**One million tokens in, one million out: three totals**

Sending 1M input tokens and receiving 1M output tokens on the Claude API adds up to $24.00, $12.00 or $0.60, depending on the model. The $24.00 total belongs to `claude-opus-5-6`, made of $4.00 for input and $20.00 for output. The $12.00 total is `claude-sonnet-5-6`, which charges $2.00 for input and $10.00 for output. The smallest, $0.60, comes from `claude-haiku-5-5`, where input is $0.10 and output is $0.50.